# Reading an IAM request aloud: namespace, action and resource on Claude Platform on AWS

An engineer files a ticket: "My script needs to show which models exist, show an agent's version history, count tokens and send a message." Turning that sentence into access on Claude Platform on AWS involves three pieces of AWS IAM vocabulary.

The first piece is the namespace. Access control on this platform belongs to IAM, and every API route corresponds to an action under `aws-external-anthropic`. Managed policies exist for common patterns, among them `AnthropicReadOnlyAccess`, `AnthropicInferenceAccess`, `AnthropicLimitedAccess` and `AnthropicSelfHostedEnvironmentAccess`.

The second piece is the action, found by starting from the route:

1. Showing models means `GET /v1/models`, which is `ListModels`. Fetching one model at `GET /v1/models/{id}` is `GetModel`.
2. Version history lives at `GET /v1/agents/{id}/versions`. `GetAgent` authorizes it along with `GET /v1/agents/{id}`. If the script first looks up agents through `GET /v1/agents`, it needs `ListAgents` too.
3. Counting tokens at `POST /v1/messages/count_tokens` is `CountTokens`.
4. Sending a message at `POST /v1/messages` is `CreateInference`, which does not extend to the counting route.

The third piece is the resource. The service's resource type is `workspace`, identified by an ARN of this shape:

```text
arn:aws:aws-external-anthropic:{region}:{account-id}:workspace/{workspace-id}
```

The engineer already has the final segment, since it is the `wrkspc_...` value that the script passes as `anthropic-workspace-id`. The region segment is never blank and has to equal the workspace's bound region.